Adaeze works in a research lab and serves as Facilitator of a Model Context Protocol (MCP) interest group, a group that identifies and discusses a problem instead of building a solution. She noticed other groups publishing status documents every three months and is worried that hers has missed several deadlines.

No deadline was missed. The quarterly update, due at the end of January, April, July and October, is a duty of MCP working groups. MCP interest groups have no reporting requirement. Two housekeeping expectations do apply: an interest group should keep its charter current, and it should keep its member list current. Adaeze can skip the report and spend the time checking that the charter still describes the group and that the member list, which lives in the project's access repository on GitHub, matches who is involved today.